**Ctrl+O for startup notices in Claude Code**

Ctrl+O is a Claude Code keyboard shortcut that shows hidden startup notices. Claude Code added this use of the key combination in version 2.1.326, which was released on November 16, 2026. A user who wants to confirm that their installation is that version or later can check with `claude --version`.